Among the research tools and APIs in the ToolUniverse integration for Claude are OpenTargets (target-disease associations), STRING (protein-protein interaction networks), KEGG (pathway and disease information), Reactome (a biological pathway database), and InterPro (protein families and domains). The integration is available as a desktop extension in the Claude Desktop App. ToolUniverse bears no responsibility for how accurate, complete, or available these external resources remain.